**Q: I'm skeptical that auto-generated test cases are realistic. What did Claude come up with in the Claude Academy Vertex AI example?**

In the course "Claude with Google Cloud's Vertex AI", Claude was asked for three AWS-related tasks, each solvable with a single Python function, JSON object or regex. The test cases it generated included:

- Create a Python function to extract the AWS region from an ARN
- Write a JSON configuration for an AWS Lambda function
- Develop a regular expression to validate an AWS S3 bucket name

In its full wording, the S3 task described a bucket name that is lowercase, alphanumeric and 3-63 characters. The three tasks cover the three output types that the course's prompt under test must produce: Python code, JSON configuration and regular expressions.